Mei-Ling builds grading tools for a university course. Her script reviews what Claude Code produced and sends it back for another pass until the result meets her rubric. Some runs honestly need a dozen rounds, but Claude Code cuts them short and ends the turn with a warning about too many consecutive blocks.

The script is a Stop hook, a user-defined shell command that can block Claude from stopping. Claude Code overrides a Stop hook once it has blocked eight times in a row with no tool call from Claude in between. When a hook legitimately needs more than eight iterations to converge, the cap can be raised with `CLAUDE_CODE_STOP_HOOK_BLOCK_CAP`.

Mei-Ling should first confirm that the extra rounds are real work. If the hook is merely repeating itself, the fix is to parse `stop_hook_active` from the JSON input and exit early when it is `true`.